**Four contrasts in Anthropic's 2026 Agentic Coding Trends Report**

Anthropic's 2026 Agentic Coding Trends Report states much of its outlook for agentic coding, the practice of having AI agents write code, as pairs of alternatives. Four of them are set side by side here.

| Question | One side | Other side |
|---|---|---|
| What is software development centered on? | Writing code | Orchestrating agents that write code |
| How is complexity handled? | Single-agent systems | Multi-agent coordination |
| Who uses agentic coding? | Engineering | Domain experts across departments as well |
| How does the organization treat it? | As an incremental productivity tool | As a strategic priority |

The first row is the central theme on which, according to the report, all eight of its trends for 2026 converge. The move toward orchestration comes with a qualifier: the human judgment, oversight and collaboration that ensure quality outcomes are maintained.

Row two is the first of the priorities that the report sets for 2026. Some complexity cannot be addressed by single-agent systems, and the report tells organizations to master multi-agent coordination to handle it.

The third row matches the report's third priority, which is to extend agentic coding beyond engineering and so empower domain experts across departments.

The last row is a forecast. The report predicts that organizations treating agentic coding as a strategic priority in 2026 will define what becomes possible, and that the others, which see an incremental productivity tool, will find themselves competing in a game with new rules.